**"Allow local MCP servers" in the Enterprise Admin Console**

**Allow local MCP servers** is a switch on the Enterprise Admin Console's **Connectors** page. Turning it off blocks local MCP servers that users add in Claude Desktop. It matters after a device with a managed profile moves to the console's configuration, because the profile's `isLocalDevMcpEnabled` set to `false` doesn't block user-added local servers there. On such a device, the profile's value affects only local (stdio) servers in the console's managed MCP servers.